In a cooking-class app, the attendance list sometimes shows a student twice after their connection drops and returns. Students held in the waiting room also confuse the screen. Diego, who maintains the React Native code, wants to know what to review.

The Zoom plugin for Claude covers event and state handling in its Meeting SDK React Native preflight runbook, with three instructions. Meeting and session state changes should be correlated with the participant's identity and role. Reconnect and waiting-room transitions should be handled explicitly. Callback, promise and event handlers should be idempotent, meaning that running one again has no additional effect; the runbook's stated reason is to avoid duplicate actions.

Diego ties each state change to a specific participant and role, writes explicit cases for reconnecting and the waiting room, and makes his attendance handler safe to run twice.